A freelance translator who writes scripts on the side pays for a Claude subscription and wondered whether she could use it for Anthropic's coding tool in the terminal.

Claude Code added subscription access in two steps. Version 0.2.96 made it usable with a Claude Max subscription, with the changelog pointing to https://claude.ai/upgrade. Version 1.0.11 extended access to the Claude Pro subscription, so Pro subscribers could use Claude Code as well. That same 1.0.11 release added a slash command for people who want to move up to a Max plan:

```
/upgrade
```

It is meant to make switching to Claude Max plans smoother. On a version before 1.0.11 but at least 0.2.96, Max was the subscription that worked; from 1.0.11 onward, Pro worked too.